**A malformed or unissued resumption token**

If the token on a request that resumes a Claude turn isn't well formed, or is a value that never came from Anthropic, the API rejects the request with a 400 status. Pass the token back with no edits to solve it. In Resumable Messages, which Claude Platform offers under the beta header `resumption-2026-10-08`, the code for this `invalid_request_error` is `resumption_token_invalid`.